A lead engineer for an HR onboarding bot is reviewing a config change that tells the Claude API to discard earlier reasoning whenever it no longer fits the chat history. She needs to decide whether it can stay on.

The change is `prefix_mismatch_behavior: "drop_block"` in `thinking.block_binding`, a preserved-thinking setting that drops a replayed `thinking` block when the conversation before it was edited. It has three sound uses: measuring, serving as a recorded stopgap while an edit is being fixed, and making a planned drop, such as after a summary your own code wrote. Leaving it on to mask a change the code keeps making is a misuse.

Before relying on it, she should run evals on the bot's own workload. While it is on, count the responses in each session whose `input_transformations` field contains a `prefix_binding_mismatch` entry, and fix the edit.